REVIEW.md in anthropic-sdk-typescript contains a casing rule for PascalCase and camelCase names. An initialism goes in capitals, as in `APIKey` and `baseURL`, unless it starts a camelCase name, as in `apiKey`. An option or property uses `Id`, as in `userId`. A product name that isn't an initialism keeps its capitals, as in `GitLab`. The rule applies to new hand-written public names, parameters and options. It does not apply to one that overrides or implements an existing one, or that is the same option on another client.